The Hooks dialog was added to the command menu of the Claude Code VS Code extension in version 2.1.269. It lets a user view hooks, and it allows adding, editing or removing them in user, project and local settings. Three kinds of hooks cannot be changed there: managed, plugin and session hooks stay read-only.